**Need a cheat sheet: environment permission, matching route. Claude Models on Google Cloud (Anthropic managed).**

Environments have seven Google Cloud IAM permissions:

| Permission | Authorizes |
| --- | --- |
| `environments.create` | `POST /v1/environments` |
| `environments.list` | `GET /v1/environments` |
| `environments.get` | `GET /v1/environments/{environment_id}`, plus reads of the work queue, its statistics and a work item |
| `environments.update` | `POST /v1/environments/{environment_id}` |
| `environments.archive` | `POST /v1/environments/{environment_id}/archive` |
| `environments.delete` | `DELETE /v1/environments/{environment_id}` |
| `environments.processWork` | Polling for work, and acknowledging, updating, stopping and sending heartbeats for work items |

Archiving and deleting are separate permissions here. `roles/claude.viewer` holds `environments.get` and `environments.list` only, while `roles/claude.user` and `roles/claude.admin` hold all seven. Some routes might not be available to your organization.